An online shop runs a Claude agent from a PHP cron job at three in the morning to clean up product data. Some tool calls stop and wait for permission. The developer's quick fix is a loop that approves everything so that the job finishes.

That fix is the wrong one for Claude Managed Agents (beta). With the `auto` permission policy, a tool call can pause for approval, and the application answers from its event-stream loop. When nobody is watching the run, the answer should be `deny`. An application should never answer `allow` to every paused call.

In the PHP SDK, the nightly job recognises a paused call as an `agent.tool_use` or `agent.mcp_tool_use` event where `$event->evaluatedPermission === 'ask'`. Since no person is present overnight, the developer changes the loop to send `deny` for each of those calls through `$client->beta->sessions->events->send()`.